**The single-cell-rna-qc skill**

single-cell-rna-qc is a skill in the Bio-Research plugin, published in Anthropic's GitHub repository anthropics/knowledge-work-plugins. It automates quality control (QC) of single-cell RNA-seq data according to scverse best practices, using filtering based on MAD (median absolute deviation) and comprehensive visualizations. Its instructions list the requests it is meant for: running QC, filtering low-quality cells, assessing data quality, producing QC metrics or plots, detecting outliers with MAD, and following scverse/scanpy best practices for single-cell analysis.